**Four questions about receiving Managed Agents events in Rust**

These answers cover Claude Managed Agents in the Anthropic Rust SDK, where the feature is in beta and its methods sit under `client.beta()`.

*Why did my program print nothing while it waited for someone to approve a tool call?*
The basic loop, `while let Some(event) = stream.try_next().await?`, deals with tool calls one by one. While a match arm waits for an approval or runs a slow custom tool (a tool that your code executes for the agent), nothing reads the session's event stream.

*Where should that waiting happen instead?*
It belongs in a separate task. Put slow tools and approvals in `tokio::spawn`, and choose `spawn_blocking` if the code blocks its thread. The loop is then free to keep reading events while the work is in progress.

*My server also accepts Managed Agents webhooks. How do I check an incoming delivery?*
Call the SDK's verifier:

```rust
let event = client.beta().webhooks().verify(&body, &headers)?;
```

One call checks both the signature and the timestamp of the delivery, and its return value is the parsed event. Give it the raw request body, exactly as your server received it, and not a value that has already been parsed.

*That call takes no secret. Where does the secret come from?*
It comes from the client. `Client::from_env()` reads the webhook signing secret from the environment variable `ANTHROPIC_WEBHOOK_SIGNING_KEY`, so set that variable in the process that handles deliveries.

On cloud platforms, these methods exist only on the `platforms::aws` and `platforms::google_cloud` clients.